**Keeping a Managed Agents agent responsive during slow tool calls**

Suppose an agent falls silent for several minutes whenever it calls a slow tool, such as a deploy, and users have to wait for the tool to return before they can ask anything else. Claude Managed Agents (beta header `managed-agents-2026-04-01`) has a feature for this case. On a supported model, the agent writes short scripts and issues its tool calls from them, which leaves it free to continue other work and answer messages in the meantime. This feature is called async tools.